**Why a colleague cannot reach the debugging page**

Sofia starts the MCP Inspector web client on her laptop and sends a teammate her machine's network address so that he can look at a tool result. He cannot connect, and she assumes that something is broken.

The Inspector is working as designed. By default it binds `127.0.0.1` and accepts requests only from the loopback origins for its port. Both defaults are security boundaries, because the Node backend behind the web client spawns processes on Sofia's machine.

For ordinary use she keeps the defaults, runs `npx @modelcontextprotocol/inspector`, and opens the printed URL locally. If she decides to expose it deliberately, binding one specific non-loopback address is allowed with no opt-in. Binding all interfaces with `HOST=0.0.0.0` is refused unless `DANGEROUSLY_BIND_ALL_INTERFACES=true` is set.